**`telemetry.forward_to` switches on client telemetry**

Configuring `telemetry.forward_to` in Claude apps gateway enables OpenTelemetry reporting from the Claude Code clients of developers connected to that gateway. Client telemetry is off by default, so this setting changes what those clients send. The gateway pushes exporter settings to them, and every interactive Claude Code client displays a security approval dialog for the pushed settings.